**How to read the top of the morning-plant-pulse Today panel**

The Operations Command Center is the dashboard published by morning-plant-pulse, a skill in Anthropic's Claude for Manufacturing plugin. Its Today panel keeps the order of the morning report in the daily-production-report skill, so it is read from the top down.

1. **Start with safety.** The compute engine's `safety:` lines (described as `lockout` in `compute-engine.md`) come first, followed by any safety-flagged diagnosis records. They outrank everything on the panel, the freshness banner included.

2. **Look for "Blocked — safety status unknown".** Any record listed here has been held out of both downtime rankings, the totals and the pricing. Each entry gives the asset, the start time and the reason.

3. **Check the freshness banner.** It sits directly beneath any safety block and opens the panel when no safety block exists; it is never reduced to a footnote. A missing or stale export takes the banner's first row, marked with a `--critical` or `--warn` pill. When the day was stored with `data_complete: false`, one sentence in the banner says so.

4. **Work through "Today's actions".** Every item states the issue, its impact, the next step and the owner role. It is also labelled as a decision (something waiting on an approval), an investigation or an observation. With no decision pending, the panel reads "No decisions waiting today".

5. **Continue to the numbers.** The remaining blocks follow in a fixed sequence: output against plan, OEE (overall equipment effectiveness), downtime, priced losses, exceptions, data problems and finally "Checked, nothing wrong".